An ID beginning with `env_` identifies an environment in Claude Managed Agents. To get a cloud one from Go code, choose a name, describe the cloud settings in a `BetaCloudConfigParams` value, and place a pointer to it in the `OfCloud` field of `BetaEnvironmentNewParamsConfigUnion`. Check the returned error before reading the ID. The Anthropic Go SDK method for this is `New` on `client.Beta.Environments`.

```go
cloud := &anthropic.BetaCloudConfigParams{
    Networking: anthropic.BetaCloudConfigParamsNetworkingUnion{
        OfLimited: &anthropic.BetaLimitedNetworkParams{
            AllowPackageManagers: anthropic.Bool(true),
            AllowMCPServers:      anthropic.Bool(true),
        },
    },
}
environment, err := client.Beta.Environments.New(ctx, anthropic.BetaEnvironmentNewParams{
    Name:   "my-dev-env",
    Config: anthropic.BetaEnvironmentNewParamsConfigUnion{OfCloud: cloud},
})
if err != nil {
    panic(err)
}
fmt.Println(environment.ID) // env_...
```